`stream.each` iterates over the events of a streamed Claude API response in the Anthropic Ruby SDK. The stream comes from `anthropic.messages.stream`, which is called here with `max_tokens`, `messages` and `model` and delivers the response over Server-Sent Events (SSE). Every item passed to the block has a `type`, which this example prints.

```ruby
anthropic = Anthropic::Client.new
stream = anthropic.messages.stream(
  max_tokens: 1024,
  messages: [{role: "user", content: "Hello, Claude"}],
  model: Anthropic::Model::CLAUDE_OPUS_5_6
)

stream.each do |message|
  puts(message.type)
end
```